**Worked example: an issue-triage skill in Claude Code**

A team wants `/triage` to analyze an issue in a separate context and report back at once. Their `SKILL.md` reads:

```yaml
---
name: triage
description: Analyze an issue and propose a fix for one component
argument-hint: "[issue-number] [component]"
arguments:
  - issue
  - component
context: fork
background: false
effort: high
metadata:
  catalog: support-tools
license: MIT
compatibility: Designed for Claude Code
---

Analyze issue $issue and propose a fix in $component.
```

As a developer types the command, autocomplete displays the `argument-hint` text. Entering `/triage 482 billing` fills the names from `arguments` by position: `$issue` becomes `482` and `$component` becomes `billing`. The space-separated string `issue component` would declare the same two names.

Because of `context: fork`, the work happens in a forked subagent context, and an `agent` field could select the subagent type. The `background` field matters only for forked skills. Its default of `true` would run the subagent in the background, so the team set `false` to make the invoking turn wait for the result.

In this forked skill, `effort: high` sets the subagent's effort level. Without the fork it would cover the rest of the current turn, overriding the session level but not the `CLAUDE_CODE_EFFORT_LEVEL` environment variable. The levels are `low`, `medium`, `high`, `xhigh` and `max`, subject to what the model offers.

Claude Code acts on none of the last three fields. `metadata` is a free-form map that the team's catalog script reads; a non-map value would be dropped, and field names such as `paths` shouldn't be reused as keys. `license` and `compatibility` come from the Agent Skills spec, the first naming the skill's license and the second describing environment requirements in at most 500 characters.